**I'm fairly new to this and a million tokens sounds abstract to me. What would I actually put in a window that big, and what work does it save?**

Anthropic gave three examples when it made the 1M-token context window generally available for Claude Opus 4.6 and Claude Sonnet 4.6. You can load an entire codebase, thousands of pages of contracts, or the full trace of a long-running agent, including its tool calls, observations, and intermediate reasoning, and use that material directly. According to Anthropic, the engineering work, lossy summarization, and context clearing that long-context work previously required are no longer needed, and the full conversation stays intact. Lossy summarization means shortening material in a way that drops some of its details.